The Bundle plugins update in the Claude Tag API (beta, Claude Enterprise only) does more than change a list. Any plugin it adds to a Claude Tag Bundle runs code, because the plugin's hooks and MCP servers execute in the Slack sessions that use the Bundle. It can also interrupt work, ending a session that's running in a channel that uses the Bundle and starting a new session to replace it.